**Update Agent URL on Google Cloud (Anthropic managed)**

Update Agent is the beta Managed Agents endpoint that changes an existing agent. On Google Cloud (Anthropic managed) it is reached at the host `claude.googleapis.com` with this full URL:

```
https://claude.googleapis.com/v1/projects/$ANTHROPIC_GOOGLE_CLOUD_PROJECT/locations/global/workspaces/$ANTHROPIC_GOOGLE_CLOUD_WORKSPACE_ID/invoke/v1/agents/$AGENT_ID
```

Three values are filled in: the Google Cloud project, the workspace ID, and `$AGENT_ID`, which identifies the agent to update.